In a tabletop role-playing app on Claude Fable 5.1, the narrator's text appears gradually on screen. During snack breaks the app repeats its last call with zero output to keep the campaign history stored, and the Claude API rejects that call. The developer fears that altering the request will stop it from matching the stored history.

The call is a prompt cache keep-alive, and `max_tokens: 0` is rejected together with `stream: true`. Streaming has to be off for it. Prompt caching matches on the prefix, the rendered `tools`, `system` and `messages`. Streaming is a transport option outside that prefix, so dropping it for one request costs nothing. In the Python SDK:

```python
keep_alive = {**last_request, "max_tokens": 0}
keep_alive.pop("stream", None)
client.messages.create(**keep_alive)
```

Regular narrator turns can keep streaming. The same handling applies on Claude Fable 5.2 and the Mythos counterparts of both models.